A developer at a solar panel installer keeps an approved list of container images for the company's cluster. While preparing to connect Claude to the quoting system, she reads that the deployment has a setup part, and she opens a ticket to approve a separate setup image whose name she cannot find.

No separate setup image is listed for release 3.0.0 of the MCP tunnel stack in Claude Enterprise. The setup component runs from the proxy image, `tunnel-gateway`, which serves both purposes. In that release the image is at `v1.0.0`.

Release 3.0.0 therefore lists two images: `tunnel-gateway`, covering the proxy and the setup component, and `tunnel-client` at `v0.4.9`, the tunnel client image. The third component, `tunnel` `3.0.0`, is the Helm chart. She can close the extra ticket and approve `tunnel-gateway` for both roles.